Claude Duet, Anthropic's proactive agent powered by Opus 5.5, is a research preview, and Anthropic warns about its limitations. It may misread a thread, or it may miscalibrate what is urgent. Claude Duet can also miss something that arrives in the time between its check-ins with the user.